A university IT manager wants a group of temporary staff kept away from the new unified Claude experience, which combines chat and Cowork. Her Claude Enterprise organization has a deprecation date for the separate chat and Cowork experience, given in the email sent to its admins, and after that date the Chat and Cowork unified toggle is no longer a separate capability.

To keep a member off unified Claude after the date, she removes Chat from all of that member's custom roles, since Chat in any one role grants it. The cost is that the member loses chat access entirely. If that is too much, she can leave Chat on and narrow what the temporary staff can do, because custom roles can still limit connectors, scheduled tasks, Computer access, and Claude in Chrome.